Both people and automation can resolve or reopen a Claude Security finding, and the Compliance API (`GET /v1/compliance/activities`) logs the two cases under one type. The `actor` tells them apart: a change by an automated Claude Security process has a system actor, with the process named in its service field. `finding_id` ("find_...") and `scan_project_id` ("spj_...") show what was acted on, and `action` holds `"resolved"`, `"reopened"` or `"unspecified"`. These state changes are recorded as `claude_security_finding_updated`.